**Reconnect or re-enable: restoring browser tools in Claude Code**

Two remedies cover most cases of absent Claude in Chrome browser tools in a Claude Code CLI session, and the `Status` line in `/chrome` tells you which applies. Re-enabling through `/mcp`, where you pick `claude-in-chrome` and then **Enable**, is the answer to "Turned off in /mcp". Selecting "Reconnect extension" from the `/chrome` menu handles "Not connected". That same menu item, plus following the message that then appears beneath the menu, is the response to "Not enabled in this session".